Token counts on a vineyard management app's dashboard puzzle its developer: the follow-up call adds only one line of forecast, yet it reports more input than the opening call did. This is how a tool loop in the Claude Messages API is billed. The second request repeats the first and adds to it, so it is billed for four things: the tool definition, the user's question, Claude's tool call and the tool's result. Anthropic's weather example on `claude-opus-5-6` shows the growth in the `usage` field of each response:

```json
{ "input_tokens": 610, "output_tokens": 74 }
```

```json
{ "input_tokens": 720, "output_tokens": 41 }
```

Input rose from 610 tokens to 720. To see what one answered question consumed, the developer adds up `usage` from both responses.